**One key for several workspaces**

A game studio keeps three workspaces on Claude Platform: one for dialogue generation, one for player support, and one for internal tooling. The developer setting up the studio's own encryption key wonders whether she must create three keys, or whether a single key will cover everything at once.

The feature is customer-managed encryption keys (CMEK), in which a key held in the studio's key management service wraps the data keys that encrypt stored data. On Claude Platform, a CMEK key protects a workspace, and one key can serve several workspaces. She can therefore create one key and attach it to each of the three workspaces.

The same workspace-level scope holds on Claude Platform on AWS and on Claude Models on Google Cloud (Anthropic managed). Claude Enterprise works differently: there, a single key protects the whole organization.